# Questions and Answers: The Limits of `/semester-handoff`

The `/semester-handoff` skill in the legal-clinic plugin of Anthropic's claude-for-legal repository writes memos that carry a law school clinic's cases from a departing student cohort to an incoming one. These questions cover where its job stops.

**Will it work if the clinic has no list of active cases?**
It needs that list as input and does not generate handoffs from scratch without clinic data. If the clinic doesn't maintain a list, the skill directs Claude to report the missing list as a blocker instead of making up cases.

**Does it close cases that finish this semester?**
No. Handoff applies to cases transitioning to the next cohort. A case closing at semester end should receive a final internal status memo for the file through `/legal-clinic:status internal`, and should be marked closed in the handoff document. The status skill supports the audiences `client | internal | court`.

**How does a memo reach the new student?**
After review, each memo is stored at:

```
~/.claude/plugins/config/claude-for-legal/legal-clinic/handoffs/[semester]/[case_id].md
```

Delivery falls to `/ramp`, the onboarding skill. When the next semester begins, `/ramp` reads the handoffs folder for the most recent semester and brings up the per-case memos matching each new student's cases.

**Once the memo is written, do the two students still need to speak?**
Yes, where feasible. According to the skill, the written memo serves as the record, but it is no substitute for talking: "the memo captures facts; a conversation captures judgment and relationship context the memo can't."